**My Claude Skill zips down to 12 MB but the folder is 45 MB on disk. Will it fit?**

No. The Skills API size limit for a custom Agent Skill applies to the uncompressed content, and the total upload has to come in under 30 MB. Compressing the bundle into a zip archive doesn't change the measurement, so your 45 MB folder is over the limit even though the archive is 12 MB. Add up the `SKILL.md` file and all supporting scripts and resources at their uncompressed sizes, then trim the bundle until that total falls below 30 MB.